# Questions and Answers: Central Control and Team Ownership on Alter Domus's Claude Platform

Alter Domus administers private markets funds and runs an AI platform built on Claude. These answers follow Anthropic's customer case study on the company.

**What is centralized?**
Every product sits on a single platform, which has one set of guardrails, one place where every AI call is governed, and one library of what has been built. The technology organization under Chief Technology Officer Demetry Zilberg made that choice early, in place of letting each team stand up AI tools of its own.

**What can teams build for themselves?**
Inside DomusAI, the company's internal AI assistant, teams can create specialist assistants for their own processes and share them. The count stood at 1,575 when the case study was written. One example is a review agent from an accounting team, which ran a "Look-up" process across 4,000 GAAP statements and saved approximately 5,000 hours, or 625 working days.

**Who configures document processing?**
Operations teams do. They own the Blueprints, the definitions of what the document processing engine extracts from each document type and how it validates the result. They adjust classification and extraction with no code and no wait for engineering, and each team's Blueprints are shared with the rest. A new document format calls for a configuration change instead of a script to write and maintain.

**Does the platform reach clients?**
Alter Domus was extending it to them at the time of the case study, with an AI assistant for questions about clients' own fund data and a tool that reads and routes incoming client email. Pilots of agents that start process steps on schedule and escalate the exceptions were planned to begin in Q4 2026.